The eval set for Anthropic's reviewer was built from past pull requests (PRs) that caused incidents, together with their reverts and fix-forwards, according to the authors of "The path to an AI-native SDLC" (December 17, 2026). Engineers who knew the code confirmed each bug. An eval set is a collection of test cases that define correct results for a team, and the authors give this account while advising other teams to build a small one.